The Claude Console is where an encryption key is verified and attached to a workspace when the Anthropic Terraform provider block uses Claude Models on Google Cloud (Anthropic managed). Terraform's part on that platform is applying the `anthropic_external_key` resource, which comes first. Grant Anthropic access to the key before attaching it, and note that an attached key can't be detached or replaced.